To set a subscription price, the developer of a camping-destination research app needs an all-in cost per report, including the web search service she rents. She starts from Anthropic's $1.61 USD per task for Claude Opus 5.5 at `medium` effort.

That figure comes from November 3, 2026 runs of DeepResearch Bench II, a research-agent benchmark, and covers model tokens only. It is the model's own tokens at list prices, read from the attempts' usage records and averaged over three runs; the evaluation harness's search and fetch tools added no charges. The agent had no shell and made 12 to 33 searches per task over an Anthropic web index with nothing dated after March 17, 2026. About a quarter of its fetches returned an error.

She should price tokens from her own usage records, add her provider's fees separately, and measure her own search counts and fetch failures.